Staying on OkHttp while altering the client that sends Claude API requests is done by copying code in the Anthropic Java SDK. It is a second resort, since the SDK's available network options are the thing to try before any replacement. The developer drops `anthropic-java` from the build and depends on `anthropic-java-core` in its place. Next, the `OkHttpClient` class is copied out of `anthropic-java-client-okhttp` and edited as part of the project. The edited client is finally used to construct either `AnthropicClientImpl` or `AnthropicClientAsyncImpl`.